**Look-alike events in Claude Managed Agents, compared in pairs**

Several event types on a Claude Managed Agents session stream seem interchangeable until a handler confuses them.

**`agent.thinking` and `agent.message`.** Only the second contains something to display, namely the agent's text output. The first says that thinking is under way and delivers none of the thinking content.

**`session.status_running` and `span.model_request_start`.** The session event means the agent is actively doing work. The span event is narrower: model inference has started, and `span.model_request_end` marks its completion.

**`span.model_request_*` and `span.outcome_evaluation_*`.** Both families share the `span` namespace. The outcome family (`span.outcome_evaluation_start`, `_ongoing` and `_end`) follows the grader's progress in outcome-oriented sessions, where work is graded against a rubric. Context compaction belongs to neither family and is reported by `agent.thread_context_compacted`.

**`session.error` and `session.status_rescheduled`.** The first reports that an error occurred during processing. The second reports what follows a retryable error: the session is (re)scheduling and is ready to be picked up by the orchestration system.

**`session.status_idle` and `session.thread_status_idle`.** One describes the session and the other a single thread. Threads have four status events, `session.thread_status_running`, `_idle`, `_rescheduled` and `_terminated`, seen mostly in multiagent sessions, where several threads are at work. The thread `_idle` event carries `stop_reason`.

**`agent.thread_message_sent` and `agent.thread_message_received`.** These are the two sides of a cross-thread message in a multiagent session. The sent event names its destination in `to_session_thread_id`, while the received event names its origin in `from_session_thread_id`.